Version 1.35.4, dated 2026-12-16, is the release number recorded as current in a README inside the anthropics/knowledge-work-plugins repository on GitHub. The number and date belong to the plugin titled "Small Business — Your AI Business Assistant", which Anthropic wrote to give Claude skills for finance, sales, marketing, operations and hiring, and which is known as the Small Business plugin.